Client-side support for the deprecated HTTP+SSE transport (Model Context Protocol version 2024-11-05, built on Server-Sent Events) begins with a POST attempt. Following MCP revision 2026-07-28, the client should accept a server URL from the user, which may point to a server on either the old transport or Streamable HTTP. It then POSTs a request to that URL with an `Accept` header listing both `application/json` and `text/event-stream`. Success lets the client assume that the server supports Streamable HTTP.